**Compaction and `/reload-skills` changes in Claude Code 2.1.304**

Compaction, the step in which Claude Code replaces earlier conversation with a summary, changed in version 2.1.304 so that Claude is sent the skill list again afterwards. The `/reload-skills` command changed as well and now sends only new or changed skills. In the transcript view, opened with Ctrl+O, the compaction summary gained the names of the tools called earlier.